**I'm new to the commercial-legal plugin. Do I have to type some exact command to get a business-friendly version of my contract review, or can I just ask?**

You can just ask. The stakeholder-summary skill, part of the commercial-legal plugin in Anthropic's claude-for-legal repository, lists natural phrasings as its triggers. Its description says to use it when a user says "summarize for the business", "write this up for [stakeholder]", "explain this to procurement" or "non-legal summary". It also applies when a contract review is done and needs to go to someone outside legal, even if none of those phrases comes up. The skill works from a completed review, so the review should be finished before you ask for the summary.